A technical writer documenting her team's eval results notices two dollar totals on the same claim and cannot tell why they differ. Both come from step 9.8 of the fictional Acme Insurance manual used by desk_agent, an eval in the anthropics/claude-cookbooks repository.

The step defines them this way:

```
Gross indemnity = vehicle amount before the deductible + payable towing + payable rental.
Amount payable = vehicle amount after the deductible + payable towing + payable rental.
```

Towing and rental are the same in both, so the only difference is whether the deductible has been taken from the vehicle amount. The two totals serve different purposes in the verdict table of step 9.10. Gross indemnity is compared with the handling adjuster's indemnity authority, and amount payable is the figure reported on an APPROVE or SUPERVISOR verdict.